A single named volume for Claude Code's `~/.claude` directory is shared by every repository whose dev container mounts it. When each project should have its own Claude Code state instead, the volume's source name in `devcontainer.json` has to differ per project. Anthropic's reference configuration in `anthropics/claude-code` gets this separation by writing `source=claude-code-config-${devcontainerId}`, and the part that provides the isolation is the `${devcontainerId}` variable.